Members of a Claude Enterprise organization that has applied the HIPAA configuration, the setting bringing local Claude Code and Cowork sessions under the Business Associate Agreement (BAA), cannot use Claude Tag, the product that works in Slack. Two other products can be switched on by an Owner in Organization settings but begin off: the one at claude.ai/design, Claude Design, and the beta product Claude Science. Both are marked Not covered under the BAA, which means protected health information (PHI) does not belong in either.